**`ResourceExhausted` (`-32025`)**

`ResourceExhausted` is an error code, `-32025`, introduced by the Model Context Protocol (MCP) Events extension proposal, SEP-3415 (created 2026-10-05). It means that a limit or quota imposed by the server was reached. The error's `data` payload gives the specifics: `data.limit` names the limit, for example `"subscriptions"`, and `data.max` MAY state the ceiling, so clients cannot count on that second field being present.